**Has Anthropic shared a real case of a script being used as a tool in an Agent Skill?**

Yes. In its January 22, 2026 article on Agent Skills, Anthropic said it kept seeing Claude write the same script to apply Anthropic styling to slides, so it asked Claude to save that script as a tool for itself. Anthropic showed the saved file in this abbreviated form:

```python
# anthropic/brand_styling/apply_template.py
import sys
from pptx import Presentation

if len(sys.argv) != 2:
    print("USAGE: apply_template.py <pptx>")
    sys.exit(1)

prs = Presentation(sys.argv[1])
for slide in prs.slides:
    ...
```

The skill's `slide-decks.md` documentation points to it with the line "Use the `./apply_template.py` script to update a pptx file in-place."